# Code Review: Moving a C# Service from Anthropic.Aws 0.4.0 to 0.7.0

**Pull request summary:** upgrade the Anthropic.Aws package of the Anthropic C# SDK and keep SDK tracing off.

```diff
- <PackageReference Include="Anthropic.Aws" Version="0.4.0" />
+ <PackageReference Include="Anthropic.Aws" Version="0.7.0" />
```

```diff
+ export ANTHROPIC_OPEN_TELEMETRY=false
```

**Comment 1, on the starting version.** The service has been pinned to 0.4.0, the release from 2026-05-11 that added an AWS client for Claude Platform on AWS. This jump crosses several later releases, and two of them affect the review.

**Comment 2, on the startup script.** The exported variable is correct. OpenTelemetry tracing entered the package in 0.6.0 (2026-10-14), and setting `ANTHROPIC_OPEN_TELEMETRY=false` is one of the two ways to disable it. The other is to initialize the client with `OpenTelemetry = false`. Either works alone. Since this service is started from more than one script, I suggest the client setting, so that the choice doesn't depend on every script exporting the variable.

**Comment 3, on the target version.** Release 0.7.0 (2026-10-20) made `AnthropicAwsClient` throw `NotSupportedException` for `UserProfiles.ActionUrls` requests. The reason is that the AWS gateway doesn't support them. Please search the repository for `UserProfiles.ActionUrls` before merging. Any such request sent through `AnthropicAwsClient` will raise that exception once this change lands, and it should be removed rather than retried.

**Author's reply.** The search found no `UserProfiles.ActionUrls` calls. I will drop the export line and put `OpenTelemetry = false` where the client is initialized.

**Verdict:** approved once the tracing switch has moved into the client's initialization.